**Stating the Zapier mode in build-connector**

The build-connector skill in Anthropic's small-business plugin tells Claude to say out loud which of two Zapier modes a build uses: on-demand actions, which Claude calls only when a skill runs, or a Zap, a standing automation on Zapier's side. Its reasoning is that owners hear "Zapier" and picture Zaps. For an on-demand build the skill suggests the wording "no Zaps, nothing runs in the background, Zapier is just the pipe." Left unsaid, the owner will wonder what invisible machinery got installed.